**Why the same skill shows up twice in Claude Code**

Seeing `my-plugin:pdf` and `docs:pdf` side by side in Claude Code can mean that one `pdf` skill was published through two routes: the plugin `my-plugin` and a Model Context Protocol (MCP) server that the user added as `docs`. The duplicate can be visible to Claude as well as to the person. Publishers who ship both a plugin and a server avoid it by picking a single location for each skill, making it either a plugin skill or an MCP skill.